"Stop using Sign in with Google" is the button that unlinks a Google account from Claude, leaving the emailed login link as the way to log in. To reach it, the user finds "Claude by Anthropic" in Google's list of connections, clicks it, and then clicks "See details." These steps are also recommended when Google login to Claude is having problems, followed by another try of "Continue with Google."